**Okay, I've decided on a breadth pass for my eval hill-climb. Mechanically, what do I do, and how deep should each fix go?**

Keep each fix minimal. List every dimension that has failures but no coverage in the artifact you are tuning, draft minimal coverage for all of them in parallel, and apply the whole set at once as a single round. Then run the eval as you would after any other round.

This knowingly departs from the one-change-per-round rule that normally governs hill-climbing a Claude-powered app. The exception is meant for the long tail, where categorization shows a dozen uncovered dimensions contributing at most 2 failures each. Those dimensions are independent, and no one addition would move the score enough to measure alone.